Which route should a Claude Enterprise team pick when it wants the content of its users' sessions? Two products offer an OpenTelemetry route: Cowork has Cowork's OpenTelemetry logging, and Claude Code has Claude Code monitoring, each requiring an admin to configure an OTLP endpoint and content-capture settings. The route Anthropic recommends works with an existing Compliance Access Key and pulls transcripts by query, and it is the Compliance API.